**Q: I closed the Claude Tag authorization server dialog right after clicking Register server. Now the address shows up under Gateways. Can I finish with Add to bundle?**

Don't. **Add to bundle** on that row of the **Gateways** table connects the address as a gateway, and after that the authorization server can't be connected.

The row exists because **Register server** records the token's audience address as a gateway. It stays registered after you close the dialog and counts toward your organization's limit of 5 gateways.

To continue, click **Connect an authorization server** again in **Authorization servers**, enter the same **Token endpoint** and **Issuer URL**, and select the subject check checkbox again. That returns you to the second step.